**Q: I assumed the Opus, Sonnet and Haiku 5.5 models all landed in the Anthropic Java SDK in one release. I'm on 2.65.0 and only see Opus. Did I miss something?**

A: They arrived in three separate releases of the Anthropic Java SDK:

- `claude-opus-5-5` was added in version 2.65.0 (2026-09-22).
- `claude-sonnet-5-5` was added in version 2.66.0 (2026-09-28).
- `claude-haiku-5-5` was added in version 2.69.0 (2026-10-07).

Your version therefore predates the Sonnet and Haiku additions, and 2.69.0 is the first release that includes all three. Version 2.65.0 also added inline tool definitions and tool-list pinning for MCP, the Model Context Protocol (beta).